`deniedModels`, introduced for third-party (3P) deployments in Claude Desktop v20.10192.0 on 2026-12-29, turned off single Claude models or a whole family, such as `opus`, in Claude Desktop. It applied even if the organization's model list included those models, and every other model stayed available. Its reach was limited: the Microsoft 365 add-in and Claude Code in a terminal were not covered.